**Q: Eval traces for a Claude app, images saved as separate files. How do I point to them?**

Put a markdown reference at the point in the turn where the payload appeared. For an image, use image syntax with a path relative to the root of the flow directory:

```
![](<path from flow root>)
```

For any other kind of file, use a link. With that reference in place, the eval report shows a thumbnail, and the analyzer subagent that reads transcripts to propose the next change can still open the real file. A bare placeholder is also possible:

```
<[binary: 12kB]>
```

Treat the placeholder as a fallback only, for payloads that aren't worth keeping.